Ilham Firdausi Putra of Pasal.id presented a session at Code w/ Claude 2026 Tokyo about a project from the Claude Code Hackathon. Its session description says that a solo developer used Claude Code to build a national legal platform for 280 million Indonesians, and that the build took one week at the hackathon.